AI technologies keep changing, and people who work with them need guidance that lasts through those changes. Delegation, Description, Discernment, and Diligence, the competencies known as the 4Ds, are intended to serve as that lasting guide. They make up the AI Fluency Framework, taught in Claude Academy's course "AI Fluency: Framework and Foundations" and built to stay relevant as AI systems evolve.